A weather app built in Python may want every question routed through its `get_weather` tool, even when Claude could reply unaided. Claude Opus 5 allows that. With `client` as an `anthropic.Anthropic()` instance and `tools` a list containing the `get_weather` definition:

```python
response = client.messages.create(
    model="claude-opus-5",
    max_tokens=1024,
    tools=tools,
    tool_choice={"type": "tool", "name": "get_weather"},
    messages=[{"role": "user", "content": "Is it cold in New York right now?"}],
)
```

This fails with manual extended thinking, and with a 400 on Claude Opus 5.6 and 5.5, Sonnet 5.6 and 5.5, Fable 5.2 and 5.1, and Mythos 5.2 and 5.1. The forcing comes from the `tool` type of `tool_choice`.